Hannah leads customer support operations. Her team uses Claude in Slack, and she wants to separate what the company spends on timed routines and channel watching from what people spend by talking to Claude.

Claude Tag is the name for Claude in Slack, and the Claude API's legacy cost report sorts its spend into five categories: `dm` (direct messages), `engaged` (a person addressed Claude), `monitoring` (watching a channel it was asked to monitor), `proactive` (responding unaddressed) and `scheduled` (a scheduled routine ran). The `claude_tag_categories[]` filter picks categories, and grouping gives each its own row:

```
GET /v1/organizations/analytics/cost_report?starting_at=2026-03-01T00:00:00Z&claude_tag_categories[]=scheduled&claude_tag_categories[]=monitoring&group_by[]=claude_tag_category
```

Usage with no category never matches the filter. The endpoint requires a Claude Enterprise plan and an API key with the `read:analytics` scope, and new integrations should use `GET /v1/organizations/analytics/cost`.